`srt-sandbox` is the dedicated local user account under which Anthropic Sandbox Runtime (srt) runs sandboxed processes on Windows, where support is alpha. Native Windows security primitives isolate the account from the calling user. The first is a Windows Filtering Platform (WFP) egress fence keyed on the account's SID, its security identifier. The second is a write-restricted token. The third is a set of explicit ACEs (access control entries) that grant or deny the sandbox access to configured filesystem paths.